**Is there a dry-run mode for memory deletions on a self-hosted `EnvironmentWorker`?**

There is, under the name `"log_only"`. For self-hosted Claude Managed Agents, the delete-propagation option decides whether files removed in the sandbox are also removed from the memory store. In `"log_only"` mode the worker performs the same checks as in `"enabled"` mode but only writes to its log what it would have deleted. Read those lines to audit the behavior before you trust `"enabled"`.

- Python: `memory_sync_deletions="log_only"`
- TypeScript: `memorySyncDeletions: "log_only"`
- Go: `MemorySyncDeletions: environments.MemorySyncDeletionsLogOnly`

You have to set it explicitly, since the default is `"enabled"`, which really deletes. Uploads and downloads continue normally in this mode.